# Troubleshooting: empty, null and surprising fields on a Managed Agents session

These entries apply to the session object that Create Session (`POST /v1/sessions`) returns in the Claude Managed Agents beta.

**`vault_ids` is `[]`.**
No vaults were supplied when the session was created. The field is an array of the vault IDs attached at creation, and it is empty when there were none. A session that did receive one shows something like `["vlt_011CZkZDLs7fYzm1hXNPeRjv"]`.

**`deployment_id` is null.**
The session was not created from a deployment reference. Only sessions created that way carry a deployment ID here. The field is also optional, so parsing code should tolerate its absence.

**`usage.server_tool_use` is missing.**
Server-tool tracking is not yet available for this session. Once it is, the object reports cumulative server-executed tool usage over all turns:

```json
"server_tool_use": {
  "web_fetch_requests": 0,
  "web_search_requests": 3
}
```

Here the server ran three web searches and no web fetches. An explicit `0` is a measured count, whereas a missing object tells you nothing about how many requests ran.

**`stats.active_seconds` is larger than `usage.active_seconds`.**
The two fields share a name but treat concurrent threads differently. An agent may be allowed to spawn session threads, and these can run at the same time. `stats.active_seconds` sums each thread's own active time, while `usage.active_seconds` counts a stretch of overlapping activity only once. If two threads run through the same 60 seconds and nothing else runs, the `stats` figure is 120 and the `usage` figure is 60. When the question is runtime cost, read `usage.active_seconds`, since pricing is based on it.